**Noise and baseline in a repeated Claude benchmark**

Noise, in lesson 38 of the Claude Academy course AI Fluency for Scientists (beta), is any benchmark item whose result differs between two runs in Claude when nothing changed between them. Learners find it by comparing the two pass-or-fail tables. The lesson says to keep both tables, because together they are the baseline for the next time a new model comes out.